Lyft's AI assistant, powered by Claude, handles support interactions for riders and drivers. It greets each customer by name and investigates that person's specific situation. According to Anthropic's case study on Lyft, the assistant resolves issues in seconds rather than minutes, where the same issues once required a 5-to-10-minute wait followed by extended back-and-forth.